**`OTEL_RESOURCE_ATTRIBUTES` and `OTEL_EXPORTER_OTLP_LOGS_HEADERS` in the long-horizon coding agent demo**

These two Makefile variables tell OTEL which CloudWatch log group should receive the AgentCore container's logs in anthropics/riv2025-long-horizon-coding-agent-demo, an archived repository. Both need the `-DEFAULT` suffix on the log group name, because AgentCore creates the group with it and logs were silently dropped without it. LEARNINGS.md gives these corrected values:

```makefile
OTEL_RESOURCE_ATTRIBUTES = \
  service.name=$(AGENT_NAME),\
  aws.log.group.names=/aws/bedrock-agentcore/runtimes/$(AGENT_RUNTIME_ID)-DEFAULT

OTEL_EXPORTER_OTLP_LOGS_HEADERS = \
  x-aws-log-group=/aws/bedrock-agentcore/runtimes/$(AGENT_RUNTIME_ID)-DEFAULT,\
  x-aws-log-stream=runtime-logs,\
  x-aws-metric-namespace=bedrock-agentcore
```

The edited values are applied with `make update-runtime-env`.